**Why narrowing a wildcard counts as adding a repository**

Changing a Claude Tag Bundle's write access list from `acme/*` to `acme/api` reduces access, yet `acme/api` must sit in a connected GitHub organization and be reachable by the GitHub App. The reason is that a current read of that list doesn't return `acme/api`. A name that appeared only in an older read is treated the same way. Update Bundle Repositories calls these added entries: each needs a connected organization, and single-repository ones also need the App's reach. The Claude Tag API is a beta restricted to Claude Enterprise organizations.